**I wrote a custom tool for Claude Managed Agents. Is the `auto` permission policy reserved for the built-in tools, or can mine use it?**

Your custom tool can use it. `auto`, the policy under which the server evaluates each call, is accepted wherever a `permission_policy` is accepted:

```json
"permission_policy": { "type": "auto" }
```

That means a toolset's `default_config` (covering all of its tools), an individual `configs` entry (covering one tool), or a custom tool. Both toolset kinds take it: the prebuilt `agent_toolset_20260401` and `mcp_toolset`, which exposes the tools of a connected MCP server. Neither toolset defaults to `auto`, so you set it explicitly.

Be careful with the MCP case. On an `mcp_toolset`, `auto` lets calls to a third-party service run with nobody reviewing them.